**A work item in my self-hosted setup has been claimed and I need to halt it. How?**

Send a StopWork request. In Claude Managed Agents (beta), self-hosted environments have a work queue, and StopWork stops an item that has been claimed from it. You identify the environment and the work item in the path:

```
POST /v1/environments/{environment_id}/work/{work_id}/stop
x-api-key: <key>
anthropic-version: 2026-10-21
anthropic-beta: managed-agents-2026-04-01
```

Authentication for this endpoint is `x-api-key`. The Python and TypeScript SDKs expose it as `client.beta.environments.work.stop`. To look at the queue's depth, pending items and workers, use the companion endpoint `GET /v1/environments/{environment_id}/work/stats`, which takes the same `x-api-key` authentication.